The wait tool (`wait_20261101`), which lets Claude pause for slow results under async tools on the Claude Messages API, takes an optional `cache_control`, as any tool does. It accepts none of the other optional tool properties. Examples of rejected ones are `strict`, `defer_loading`, `allowed_callers` and `eager_input_streaming`. Putting any of them on the wait tool's entry makes the API return a 400 error.